An engineer inherits the Kubernetes agent deployment of a concert-venue booking system and is asked to put a proxy in front of its sandboxes. The person who installed it has left, so she first needs to know what to collect.

The egress gateway of self-hosted Claude Managed Agents, `cma-egress`, is added on top of an existing Kubernetes deployment. She needs that deployment's `REGISTRY`, `TAG` and `PLATFORM` variables and both values files, `cma-server-values.yaml` and `cma-values.yaml`. Commands run from the top directory of the installed release's archive, with OpenSSL 3.0 or later.

If Argo CD or a similar tool manages the deployment, she turns off its automated sync before starting. Otherwise the tool can revert her changes and restart what she stopped. Sync stays off until everything runs again and the tool's source matches what she deployed.